**Why with-skill and baseline runs launch together**

To have all test runs finish at about the same time, Claude launches them at once: every test case gets a subagent that uses the skill and a baseline (comparison) subagent, both spawned in one turn. Starting the with-skill runs first and returning for baselines afterwards is what Claude is told to avoid. A with-skill subagent is handed the skill path, the task prompt, any input files and the outputs to save, and it writes to:

```
<workspace>/iteration-<N>/eval-<ID>/with_skill/outputs/
```

This procedure is Step 1 of evaluation in the skill-creator skill, found in the anthropics/claude-plugins-official repository.